A missing `evaluation` object next to `evaluated_permission: "deny"` is how Claude Managed Agents reports a call to a tool that isn't enabled in the session. Normally `evaluation` names the permission policy that produced an outcome. Here the server denies the call without evaluating any policy, so no policy can be named. An agent whose toolset has `{ "name": "web_fetch", "enabled": false }` and that names `web_fetch` anyway produces an event of this kind.